The `agent` object inside a thread describes that thread's agent. In the sample response of List Session Threads, part of the Claude API's beta Managed Agents API on Amazon Bedrock, it has an `id` prefixed `agent_`, plus `name`, `description`, `system`, `model`, `tools`, `skills`, `mcp_servers`, `version` and `"type": "agent"`. This excerpt leaves out `system`, `model` and `tools`:

```json
"agent": {
  "id": "agent_011CZkYqphY8vELVzwCUpqiQ",
  "description": "A focused research subagent.",
  "mcp_servers": [],
  "name": "Researcher",
  "skills": [],
  "type": "agent",
  "version": 1
}
```